All three Opus retirements fell within 2026. The most recent, on Aug 5, ended `claude-opus-4-1-20250805`, the ID of Claude Opus 4.1. Before it came Jun 15, for `claude-opus-4-20250514` (Claude Opus 4), and Jan 5, for `claude-3-opus-20240229` (Claude Opus 3). A configuration naming any of them points to a model that the Claude API, and the platforms on its schedule, no longer offer. The dates do not bind Amazon Bedrock or Google-managed Google Cloud.